A wedding-planning app shows its owner a home-made dashboard of Claude API input and output tokens per day. She has trimmed prompts until the charts look lean and assumes the dashboard tells the whole cost story.

Two costs never appear in token counts alone. The first is a price modifier: a request that sets `speed`, `inference_geo`, or another parameter billed at a premium over the standard rate. The second is refusals, meaning responses that end in `stop_reason: "refusal"`, some of which are billed.

A cost profile built from the request-building code checks both. Search every place where requests are assembled for premium-billed parameters, and take their rates from Anthropic's Pricing page. Then work out what share of responses end in `stop_reason: "refusal"`. When that share is meaningful, give it a line of its own in the profile.